**Q: Is there anything for BWG Global Research that I can hook up to Claude?**

Yes. BWG Global Research is listed as a plugin in the Claude Marketplace on claude.com, at claude.com/marketplace/plugins/bwg-global-research. The listing has an "Add to Claude" link, which opens in a new tab. The plugin appears under the tagline "Primary Research & Data. Actionable Intelligence." BWG describes it as a way for investors to reach the firm's proprietary primary research from AI tools, with what a user can do depending on their subscription entitlements.